A project-management bot reaches a ticket tracker and a team wiki through remote servers that supply its tools. The bot runs on Claude Opus 5.5, and its maintainer is listing what those connections need before an upgrade to Claude Opus 5.6.

The bot uses the MCP connector, which links Messages API requests to MCP (Model Context Protocol) servers. Two migration steps concern it when the starting model is Claude Opus 5.5, 5, 4.8, 4.7, 4.6, 4.5, 4.1, Claude Sonnet 5.5, or Claude Sonnet 5.

First, pin the MCP tool lists. Pinning is a beta capability, and the step applies if you use the MCP connector. Second, rename any MCP server that the API rejects. The maintainer can run the tracker and wiki servers against Claude Opus 5.6 in a development environment, see whether either is rejected, and rename it before switching production traffic.